**Not a typo: the release has no such option**

An engineer maintaining a hotel concierge agent on Kubernetes gets a log message in the form `'server' has invalid keys: {setting}` while starting a release of self-hosted Claude Managed Agents. She spends ten minutes changing the option's value and adjusting its indentation, with the same result each time.

Changing the value won't help. A `has invalid keys` message means that the release being started has no setting by that name. The remedy is to delete the setting that the message names.

On Kubernetes, server settings are found under `server.config` in the server values file, so that is where to remove it. After saving the file, run the same command that failed.